To find the calls to one tool in a Claude Managed Agents session, a Developer or Admin can type the tool name into **Filter events** and press Enter to move from match to match. An ID, a type or some text works as well. Copying or downloading as JSON with that filter on produces a filtered export. These controls belong to the Console session viewer's transcript, which organizes thinking, tool calls (inputs and results) and streaming text by model request.